To mark a Claude Code plugin as an alpha, a beta or a release candidate, the author appends a suffix to the semantic version number. An alpha looks like `"1.0.0-alpha.1"`, a beta like `"1.0.0-beta.2"`, and a release candidate like `"1.0.0-rc.1"`. These strings, listed in the manifest reference of Anthropic's plugin-dev plugin, go in the `version` field of the plugin manifest, `plugin.json`.

```json
{
  "version": "1.0.0-rc.1"
}
```